**Q: Our agency just rolled out Claude for Government. Do we go through the same support queue as everyone else, or is there something separate?**

There is a separate route. Anthropic built a specialized, prioritized process for Claude for Government customers to reach Anthropic Support, and it is designed to keep your agency's sensitive information secure while you get help. Access to it is limited by role: only Claude for Government Desktop Org Admins and Tenant Admins can use it. If you hold one of those two roles, you can open a request yourself. Anyone else at the agency should pass the issue to an Org Admin or Tenant Admin, who then submits it to Anthropic Support.